**The `Svg` child of `Shader`**

The `Svg` inside a Claude Code mod's `Shader` element is the picture the shader's output is drawn over in the Desktop app's Code tab (Claude Code v2.1.326 or later). It also stands alone: whenever the shader can't run, for example with reduced motion turned on, users see nothing but this `Svg`. Draw it as a finished picture for that reason. The `glow` example uses a full dark blue rectangle.

```javascript
const STILL =
  '<svg xmlns="http://www.w3.org/2000/svg"' +
  ' viewBox="0 0 1 1" preserveAspectRatio="none">' +
  '<rect width="1" height="1" fill="#1a3a9c"/>' +
  '</svg>'

Svg({ source: STILL, alt: 'A dark blue background' })
```